An executive overview built around KPI cards, which show headline numbers, is one job that calls for the `/build-dashboard` skill in Anthropic's Data Analyst plugin. Three others appear in the skill's description: query results that must become a self-contained report to share, a team monitoring snapshot, and several charts with filters gathered into one browser-openable file. The plugin is named `data` and lives in the GitHub repository anthropics/knowledge-work-plugins.